A warehouse inventory assistant got a Claude API authentication error during an outage that left it unable to renew its token. The on-call engineer is puzzled, because the cached token still had about half a minute before it expired.

This is the expected behavior of the Anthropic SDK with Workload Identity Federation, which swaps an identity provider's JWT for a short-lived Anthropic access token. At expiry minus 30 seconds the SDK performs a mandatory refresh. If the exchange fails at that point, the result is an error, because the cached token is too close to expiry to be safe to use.

The earlier advisory refresh, at expiry minus 120 seconds, is more forgiving: if the token endpoint cannot be reached, the SDK continues with the cached token. The engineer should therefore look into why the exchange failed, since the SDK stops relying on its cache at the 30-second mark.